No Cows, a plugin in the Claude marketplace on claude.com that connects Claude to the no-cows board, includes board management among its features. Its listing names six actions under that heading: claim, move, comment, label, propose and open a PR (pull request). They are offered through the no-cows MCP connector.